**Q: My manager wants to know what the output of a Claude API cost pass is. Just a smaller bill?**

The cost-optimization workflow, started with `/claude-api cost-optimize`, hands back two deliverables. The first is the cost profile and plan: a written account of where the tokens go, which cost levers (caching, batching, effort, model choice and so on) were chosen, and which were passed over. The second is the changes themselves, delivered as one diff per lever. A smaller bill isn't guaranteed on the day the pass ends. Changes are applied and measured only where you approved the runs, and the others stay proposals. If no lever was worth pulling, the second deliverable is simply "no changes recommended".